The model, the output token limit and the conversation for one batched Claude API request have to be packaged together before they can fill the `params` field of a batch entry. For the Message Batches API (asynchronous processing of Messages API requests), the Anthropic Python SDK supplies a type for that package. Its name is `MessageCreateParamsNonStreaming`, and its module is `anthropic.types.message_create_params`.

```python
from anthropic.types.message_create_params import MessageCreateParamsNonStreaming
from anthropic.types.messages.batch_create_params import Request

Request(
    custom_id="request-2",
    params=MessageCreateParamsNonStreaming(
        model="claude-opus-5-6",
        max_tokens=16000,
        messages=[{"role": "user", "content": "Describe how glaciers form"}]
    )
)
```